Roots is the MCP feature for querying workspace boundaries. With it, a server asks the host which directories the user approved, instead of hardcoding a root directory. The `build-mcp-server` skill's server-capabilities reference calls roots particularly relevant for MCPB local servers, which are local stdio servers packaged with their runtime. The client must support `roots: {}`, and where it doesn't, the fallback is a config environment variable.